**Questions from a team adopting `/eval-builder`**

*A bug reached our main branch after review. Does Claude Code offer a way to learn from it?*
Yes. That is one of the situations the `/eval-builder` command (public beta, Claude subscription required) is meant for. It helps you find out why `/code-review` missed the bug and close the gap with a rule in `REVIEW.md`.

*When else would we run it?*
Two other occasions fit. One is evaluating `/code-review` on your own code, to see which past bugs it catches and where its gaps are. The other is a pending change to the root `REVIEW.md`, which you can check for benefit before merging.

*Claude picks the pull requests for the test set. Do we accept them as they come?*
No. The test set is the list of past pull requests that `/code-review` runs on, and you verify it first. Check that each pull request really introduced its bug and that the description is accurate. Only then tell Claude to save the set.

*Where is the set stored, and how do colleagues get it?*
Claude saves it to this folder, which you commit to share it with the team:

```text
.claude/code-review/eval/
```

*The eval gave us totals. How do we learn which bugs were missed?*
Ask Claude. Each score pools many pull requests, so the individual misses and their reasons come from a follow-up question.

*Can we revisit last week's run?*
You can. Results are kept next to the test set, so Claude can answer questions about earlier runs.